**Which npm packages for the Zoom plugin's S2S OAuth + Redis example?**

Five packages, installed with one command. The "S2S OAuth with Redis Caching (Production Pattern)" example in the Zoom plugin, a partner-built Claude plugin in Anthropic's knowledge-work-plugins repository, uses:

```bash
npm install express redis axios query-string dotenv
```

Each has a visible job in the Node.js code. `express` runs the web server and routers, `redis` provides the client that caches the access token, and `axios` makes the HTTP calls to Zoom. `query-string` builds the form-encoded body of the token request, and `dotenv` is loaded at the top of `index.js` with `require('dotenv').config()`.